**Obtaining the eligibility list without API access**

A CSV file plus a version ID is what your Anthropic account team sends when your platform can't use the API to fetch the Enterprise Frontier Safeguards (EFS) eligibility list. Request the current list from them, then each later version, and each one comes in that form. Platforms able to call the Claude API download the list that way, because no download control for it exists in the Claude Console.